A tokenizer's vocabulary is the set of unique token IDs that it can produce, where a token is a chunk of text with a numerical ID. Language models such as Claude receive their input as IDs from such a vocabulary. The ideal token size and vocabulary size remain a matter of exploration and research, but most public tokenizers aim for a middle ground of one token per word or subword.